Key attachment is the last step of turning on Enterprise Frontier Safeguards (EFS) in a linked workspace, a workspace tied to one customer's user profile, and it applies only if the customer uses a key. The key can go in the same Claude Admin API request that attaches the bucket, or in a later request. Either way, nothing should be sent through the workspace until the key is attached.